# Which Brand Voice File Do You Need? A Decision Guide

This guide matches common goals to files in the Brand Voice plugin, which Tribe AI built for Claude Cowork and which lives in the `anthropics/knowledge-work-plugins` repository.

**If you want to tailor the plugin to one project,** take the template `settings/brand-voice.local.md.example` and copy it into the project as `.claude/brand-voice.local.md`. The copy is where the company name, enabled platforms and known brand material locations are filled in.

**If you are checking how the plugin is declared or connected,** open `.claude-plugin/plugin.json` for the manifest or `.mcp.json` for the 7 MCP server connections. The top level also has `README.md` and the directories `agents/`, `commands/`, `settings/` and `skills/`.

**If you want to see who does a piece of autonomous work,** choose among the five agent files in `agents/`:

- Platform search is handled autonomously by `discover-brand.md`.
- Sales call transcripts are analyzed by `conversation-analysis.md`.
- Brand documents are parsed by `document-analysis.md`.
- Brand-aligned content is created by `content-generation.md`.
- The compliance and open questions audit belongs to `quality-assurance.md`.

**If you want to understand enforcement,** start from the design decision "voice is constant, tone flexes," which the plugin's README offers as a clear mental model for enforcement. The `brand-voice-enforcement` skill has a reference file that echoes the phrase, `voice-constant-tone-flexes.md`, containing the "We Are / We Are Not" framework and a tone matrix.

**If you prefer concrete illustrations,** the same skill's other reference file, `before-after-examples.md`, collects content type transformation examples.